Hitting a weekly limit or a five-hour session limit earlier than usual can happen after you start using the Claude Duet research preview. Its background activity, such as the morning brief and check-ins, is counted against your plan's usage limits. The rate matches that of chats in Claude. There is no additional charge on a Pro, Max, or Ultra plan while the research preview runs, since Claude Duet is included with those plans.